**Declaring the empty starting shape of a new tracker**

Owen is writing several scripts that share one set of tracking data for his email assistant, and each script spells out its own idea of what "empty" looks like. He wants a single file that names the data and gives its starting value.

A UI state template does this in the design for the TypeScript email agent demo in `anthropics/claude-agent-sdk-demos`. UI state is persistent, typed data that components render. In the example use cases of the demo's UI State and Components Specification (a design spec, not shipped documentation), every UI state file exports a `config` typed as `UIStateTemplate<StateType>` with four fields: `id`, `name`, `description` and `initialState`.

```typescript
export const config: UIStateTemplate<PackageTrackerState> = {
  id: "package_tracker",
  name: "Package Tracker",
  description: "Tracks package deliveries",
  initialState: { packages: [] }
};
```

Owen would copy this shape, substituting his own state type, ID, labels and empty values.